A context window of 1M tokens by default, with 1M also being the ceiling, and a maximum of 128k output tokens: these limits apply identically to two models on the Claude API. Their tokens are counted with the tokenizer that first arrived with Claude Opus 4.7. The models with this set of specs are Claude Fable 5.2 and Claude Mythos 5.2.